The use-case-triage skill in Anthropic's ai-governance-legal plugin (claude-for-legal repository) handles uncertain dates differently when the practice profile's `## Who's using this` Role is Non-lawyer. Claude is told to replace an uncertain effective date, phase-in, threshold or deadline with "effective date: confirm with counsel" or "threshold: confirm with counsel". It then collects those items in a final section titled "Things I'm not certain about — ask your attorney to confirm before relying on this:", listing what was said, what's uncertain and why it matters. The reason is that someone unfamiliar with `[verify]` reads the tagged date as certain. Lawyer-role users keep the inline tags.